**Decision guide: does the Tree-Structured Planning plugin match the task?**

This guide is for someone browsing the Claude marketplace on claude.com who comes across the plugin called Tree-Structured Planning. Its maker goes by that name as well. The plugin is described as an integration between coding agents and Tree-Structured Planning, abbreviated TSP. The questions below match common needs to what the plugin's listing says it does.

*Does a coding agent need to see a plan that was written in TSP?* Reading TSP plans is the first capability that the listing names.

*Does implementation work need to be directed somewhere?* The second capability is routing, which the listing words as "route implementation work".

*Should the agent report how far it has got?* The plugin lets an agent write its progress back, and the destination that the listing gives is "the canvas".

*Is the starting point existing code, with the question being what governs it?* The fourth capability handles this case. The listing's phrase is "reverse-map code to governing nodes", so the lookup runs from the code to the nodes that govern it.

A yes to any of these four questions corresponds to something the maker says the plugin does. Those four capabilities are the only ones the listing names, so a need outside them has to be checked elsewhere. Two places are offered for that: the site https://treestructuredplanning.com, which the listing gives for learning more, and the "View source" link for the plugin on its marketplace page.